**Q: Early adopters of Claude on Amazon Bedrock: who were they?**

Anthropic named LexisNexis, Lonely Planet and Ricoh USA in its September 28, 2023 announcement that Claude was generally available on Amazon Bedrock. It said that Claude had seen strong organic adoption from leading enterprises, including those three, since Anthropic announced its integration with Amazon Bedrock in April. The same announcement also described the asset management firm Bridgewater Associates using Claude to create an Investment Analyst Assistant. Amazon Bedrock is the fully managed service that gives Amazon Web Services (AWS) customers secure cloud access to foundation models.